Three small jobs are on the roadmap at a furniture manufacturer: one lists the add-ons that extend Claude for staff, one publishes new builds, and one feeds a security review. The developer must tell the primary owner what each key should be allowed to do.

These jobs use the Plugins API, available only to Claude Enterprise organizations without HIPAA readiness enabled. Four API key scopes govern it:

- `read:plugins`: every `GET` endpoint, plus marketplace validation (checking marketplace content before connecting it).
- `write:plugins`: every `POST` and `DELETE` endpoint, marketplace validation included, but no reads.
- `read:org_audit`: read-only, meant for security-audit integrations.
- `read:compliance_org_data`: read-only, and it reads plugins only while the Compliance API is on.

The lister gets `read:plugins`, the publisher `write:plugins`, and the review `read:org_audit`. Should two jobs merge later, one key can carry several scopes.